An agent that you defined last week is absent from today's Claude API results. Before recreating it, consider which workspace your current login token is scoped to. Agents, sessions and files that seem to disappear were most often created under a different workspace than the one the token now covers, and the API hides resources outside the token's workspace. The Anthropic CLI reports the active workspace through `ant auth status`.